A `headersHelper` on a marketplace's `url` source is a command that Claude Code runs to generate HTTP headers for that plugin marketplace's requests. It runs only when the marketplace URL begins with `https://`. For a URL with any other beginning, Claude Code skips the command, and the requests carry just the headers written in the source's `headers` field. A URL such as `https://plugins.example.com/marketplace.json` meets the condition.